"Scheduled events" is a group of five Zoom Scheduler API endpoints in the Zoom plugin's granular OAuth scopes reference. Three of them read data (get, list and get attendee), one patches and one deletes. Each scope also exists with an `:admin` suffix.

```
Get scheduled events          scheduler:read:scheduled_event
Patch scheduled events        scheduler:update:scheduled_event
Delete scheduled events       scheduler:delete:scheduled_event
List scheduled events         scheduler:read:list_scheduled_events
Get scheduled event attendee  scheduler:read:scheduled_event_attendee
```